# Worked example: a 1M auto-compact window in Claude Code cloud sessions

Priya runs long Claude Code cloud sessions on `claude-opus-5-5`. With no auto-compact window set (the fill level that triggers compaction), current native 1M models such as Opus 4.7 and later compact near 400K tokens, later in some cases, and cloud sessions can compact before that threshold. She wants the full 1M.

She is signed in with a claude.ai subscription and earlier chose **Keep** in the prompt titled **Autocompact now defaults to 400k tokens**. An **Apply** or **Keep** answer can carry over to cloud sessions, but her new session doesn't follow it. The remedy is to save or clear the window for cloud sessions, so inside the cloud session she runs:

```text
/autocompact 1M
```

With a subscription sign-in, the size is saved to her account for the current model, as long as she is outside a project thread and `CLAUDE_CODE_AUTO_COMPACT_WINDOW` is unset. Running `/autocompact auto` would clear it.

Next she wants later sessions on one repository to use 1M. She commits this to the repository's `.claude/settings.json`:

```json
{
  "modelSettings": {
    "claude-opus-5-5": { "autoCompactWindow": 1000000 }
  }
}
```

That entry covers one model version. To cover every model, she could add a variable to her cloud environment:

```text
CLAUDE_CODE_AUTO_COMPACT_WINDOW=1000000
```

Two session types behave differently. A project's threads keep their own window. Cloud scheduled tasks don't use the size saved to her account, but on a current native 1M model their default window is already 1M.